**Briefing: the triage-nda skill in Anthropic's Legal plugin**

Anthropic's GitHub repository anthropics/knowledge-work-plugins contains a Legal plugin for in-house legal teams, and one of its skills is triage-nda. The skill gives an incoming non-disclosure agreement (NDA) a rapid screening and sorts it into one of three routes:

- **GREEN** means standard approval.
- **YELLOW** means counsel review.
- **RED** means full legal review.

A user starts it with a slash command, and its argument is an NDA file or the NDA's text:

```
/triage-nda
```

The skill's description names three occasions for using it. The first is the arrival of a new NDA from sales or business development. The second is screening an NDA for embedded non-solicits or non-competes, or for missing carveouts, which are the exclusions that take certain information or disclosures outside the confidentiality duty. The third is deciding whether an NDA can be signed under standard delegation.

Input can come in several forms. The skill accepts an uploaded file in PDF, DOCX or another document format, a URL that points to the NDA in a document system, or text pasted directly into the conversation. When the command arrives with no NDA at all, the skill instructs Claude to prompt the user to supply one.

One limit applies to everything the skill produces. It tells Claude that it assists with legal workflows but does not provide legal advice, and that qualified legal professionals should review all of its analysis before anyone relies on it.